**What details do Office agents log about an uploaded file?**

*Specifically, will the filename land in our OpenTelemetry collector?*

It will. Each `file.upload` span that Office agents send to a custom collector carries `file.upload.filename`, the original filename, which is classed as user-generated content and isn't redacted. The span has four more attributes:

- `file.upload.size_bytes`: the file size
- `file.upload.mime_type`: the MIME type
- `file.upload.file_id`: the file's Anthropic Files API identifier
- `file.upload.success`: a boolean for whether the upload succeeded

You get one span per uploaded file, and only when users sign in with a Claude.ai account. Direct-provider deployments (Amazon Bedrock, Google Vertex AI, gateway) don't have file upload, so they don't produce this span.